Reviewing a colleague's setup, Beatriz, a security analyst at a furniture retailer, asks what stops a hacked or badly configured vendor server from tricking Claude Desktop into sending the app's secret somewhere else.

The answer is the **Authorization server** field of the Claude Desktop managed MCP server. It is required whenever **Client secret** or **Client secret helper script** is set. The field holds a JSON array with the authorization server's `issuer` value, exactly as its metadata states it, for example:

```json
["https://api.box.com"]
```

Claude Desktop sends the secret only to the token endpoint of the issuer named there. A misconfigured or compromised MCP server therefore can't redirect the token exchange, and the secret with it, to another server. The field appears when the **OAuth** menu is set to **Bring your own client**.